**Some of my mapped Security posture events have no IP address or email. Is my OCSF converter broken?**

Check the actor type first. In the OCSF (Open Cybersecurity Schema Framework) 1.6.0 mapping for Compliance API Security posture activities, four attributes apply only to a `user_actor`:

- `actor.user.uid`, from `actor.user_id`
- `actor.user.email_addr`, from `actor.email_address`
- `src_endpoint.ip`, from `actor.ip_address`
- `http_request.user_agent`, from `actor.user_agent`

A `system_actor` fills none of those. It alone fills `actor.app_name`, from `actor.service`. An event with a system actor and no IP or email is therefore mapped correctly. An attribute is also left out whenever its activity field is absent or `null`. OCSF 1.9.0 deprecates `actor.app_name` in favor of `actor.application`.